**Three quick checks for a failed slash command**

A missing Git repository, denied write permissions and an absent required file are common issues that a Claude Code slash command can test for after a failure. One short shell command covers each:

```bash
git rev-parse --git-dir 2>&1
test -w . && echo "OK" || echo "DENIED"
test -f config.yml && echo "Found" || echo "Missing"
```

In order, they check for the repository, report whether the current directory is writable, and report whether `config.yml` exists. All three come from the "Diagnostic command" sample in `marketplace-considerations.md`, a reference of the command-development skill in anthropics/claude-plugins-official.